**Getting a `400` when a worker posts its tool result. Self-hosted Claude Managed Agents. The result references a PDF by link. Related?**

Yes, the link explains it. A self-hosted Claude Managed Agents server returns a `400` error for any worker tool result that has a `url` source. Workers can't return images or documents by URL, so the PDF reference has to come out of the tool result.

Don't confuse this with the rule for user messages. There, a `url` source does load when the server calls the Claude API with no model gateway, and otherwise the model gets only the URL. A worker's tool result has no such exception: a `url` source in it is rejected.